Pairing a Claude Mythos model with `browser_toolset_20260801`, the Messages API entry for the browser use tool, narrows a choice among Microsoft Foundry (hosted on Azure), Claude Platform on AWS, and Amazon Bedrock (bedrock-runtime) to one option. The first two list no Mythos version for this tool, which has Claude operate webpages in an application-run browser. That leaves Amazon Bedrock (bedrock-runtime), where Claude Mythos 5.1 and Claude Mythos 5.2 are supported and Claude Mythos 5 is left off.